Research is a Claude feature that can find current transaction data, such as recent exit multiples, across multiple sources. It takes a few minutes to run but delivers a thorough report with verified citations. When financial data connectors are enabled, which give Claude access to financial data providers, Claude can cross-reference the user's internal knowledge with external market data.